HIPAA readiness, rather than legacy zero data retention (Legacy ZDR), is the arrangement Anthropic directs organizations to when they handle protected health information (PHI) and call Claude through Microsoft Foundry. Legacy ZDR does not have to be added alongside it. The arrangement has limits: Claude Code through Microsoft Foundry is excluded, and further exclusions exist. Review Anthropic's list of what HIPAA readiness does not cover before any PHI goes to Claude.